**Paying for API calls in a nonprofit genomics lab**

Dr. Amara Osei runs a small genomics group at a nonprofit research institute. Her postdocs want to use Claude to help analyze genetic data, but the grant has no line for software usage, and she has been covering small test runs from a discretionary fund.

Anthropic's AI for Science Program fits her situation. It provides free API credits to researchers in academia and nonprofit organizations who work on high-impact scientific topics that Anthropic considers high priority, with a particular focus on biology and life sciences applications. Her institute is a nonprofit and her subject is in the life sciences, so she might qualify. Acceptance is not automatic: she completes the program's application form with details about her team and project, and Anthropic evaluates it. The credits cover API use of the standard Claude model suite.